A developer named Kofi is writing an MCP (Model Context Protocol) client that wakes an agent whenever someone posts in a Slack channel. His first draft pastes each incoming message straight into the model's context, although the output of tool calls already passes through a cleaning step in his code.

SEP-3415, the MCP Events extension proposal created 2026-10-05, covers this case. The extension delivers event occurrences whose payload comes from an external system, and it says clients SHOULD sanitize or sandbox those payloads before presenting them to an LLM. No new security model is needed: clients follow the one that the MCP specification already defines for tool results. Kofi therefore routes every event payload through the same sanitizing or sandboxing step that handles his tool results, whether the event arrived by poll, push or webhook delivery.